A paralegal drafting in Word wants Claude to pull clauses from the firm's precedent library, but the link shows a message that the server "refused the credentials it was sent (HTTP 401)". She never typed a password and wonders which credentials it means.

The firm deploys the Claude for M365 add-ins through Amazon Bedrock, and the library is a connector, an MCP server that the admin configures. This error means the add-in tried to connect without a user sign-in, and the server answered `401`.

The repair lies in the admin's configuration. For a server in `mcp_servers`, the admin checks or adds the entry's `headers`, or sets `"discover": true` if users should sign in with OAuth. For a server from the Enterprise Admin Console, the admin checks "Headers" and, if a credential is needed, sets "OAuth" to "Auto-register (dynamic client registration)".